Consider a single sign-on caller who belongs to both `staff` and `team-7` on a self-hosted Claude Managed Agents server. If `staff` is paired with `user` and the pattern `team-?` is paired with `developer`, both pairs match, and the highest matching role wins. In that pattern `?` stands for one character, while `*` would stand for any run of characters, and a plain group name matches exactly. These `group` and `role` pairs, which can also grant `admin`, make up the `roles` field of an OpenID Connect issuer's entry in `auth.issuers`.